Halfway through untangling a family tree, a genealogy app's assistant on Claude Opus 5.5 seems to lose the thread of why it ruled out one great-grandfather. The app saves only the visible text of each reply and rebuilds the next request from that text.

The missing piece is the thinking block, the part of an API response that holds Claude's reasoning. Claude can build on reasoning from an earlier turn only if the application includes those blocks in later requests, so the app has to store each assistant turn whole and send it back exactly as the Claude API returned it.

Returning a block doesn't guarantee that it gets used. Preserved thinking, a Claude Platform feature that Claude Opus 5.5 supports, determines which returned blocks the model can use. Each block is tied to what came before it and to the model, and for some models to the account.